`No AWS config found`, in the details of the card `Couldn't start Claude Code on <host>`, means that Claude Desktop sees neither a `config` nor a `credentials` file in the AWS folder on the host of an SSH remote session. Add the named profile on the host, or make the files readable for the user's account, then have the user try again. If a launcher should start Claude Code, check that the host names one.